**Step one of the action-creator skill**

The `action-creator` skill in Anthropic's Email Agent Demo begins with a step titled "Understand User-Specific Workflow." Before writing a template, Claude is told to parse the user's request for four things. User context means the user's specific vendors, customers or teams. Operation means the specific action needed, such as sending to ACME Corp or forwarding to the engineering team. Parameters are what varies per execution, such as invoice number, priority level or days old. Frequency is how often the user will use the action.